The hook-development skill is one of the seven skills in the plugin-dev toolkit, a toolkit for building Claude Code plugins that is kept in the anthropics/claude-plugins-official GitHub repository. Among its contents are three utility shell scripts: `validate-hook-schema.sh`, `test-hook.sh` and `hook-linter.sh`. Together they help a developer validate, test and lint Claude Code hook implementations before deployment. The scripts have their own README at `plugins/plugin-dev/skills/hook-development/scripts/README.md`.